One long block of text drives the help chat of an invoicing app, with plan details, tone advice and prohibitions tangled together, so every fix risks breaking something else. Anthropic's customer support agent guide builds a Claude task prompt in three layers. Static context about the company and its products is written first. Sample conversations come second, and guardrails, meaning the dos and don'ts, come third. Only after each part exists are they merged into one string. In the guide's Python car insurance example, which runs on Claude Opus 5.6, the merge preserves that order:

```python
TASK_SPECIFIC_INSTRUCTIONS = " ".join(
    [
        STATIC_GREETINGS_AND_GENERAL,
        STATIC_CAR_INSURANCE,
        STATIC_ELECTRIC_CAR_INSURANCE,
        EXAMPLES,
        ADDITIONAL_GUARDRAILS,
    ]
)
```

Writing piece by piece makes debugging easier, because a single part can be adjusted quickly. The invoicing team would sort its text into plan facts, model chats and rules.